**Claude in Chrome before and after: a comparison**

Claude in Chrome is Anthropic's browser extension, and its side panel is where a user gives Claude a task. Anthropic's announcement of August 12, 2026 described two differences from earlier versions of the extension: one in how sessions work and one in how Claude's actions are overseen.

**Sessions, before.** A session in the side panel stood apart from sessions in the Claude apps. Neither context nor conversations carried between the two.

**Sessions, after.** The side panel runs Claude Cowork, the same session used on desktop, web, and mobile for longer work with many steps. Cowork sessions belong to the user's account and are not tied to a single device, so work begun in the browser can be picked up later somewhere else.

**What the new session carries.** Side panel conversations now appear in the user's history. Skills and connectors function in the browser. A task opened in a tab does not have to end there, because the desktop, web, and mobile apps can all be used to finish it.

**Oversight, since the pilot.** After the Claude in Chrome pilot, Anthropic added a separate check on Claude's own actions. The check compares a consequential action, such as sending a message, with what the user originally asked for and blocks a mismatch. Anthropic says that this arrangement "creates fewer interruptions while maintaining oversight."